**Q: I put together a Claude Cowork plugin that my teammates want. How do I get it to them?**

Share it through your organization's marketplace, which is how team plugins for Claude Cowork can be distributed. A plugin can bundle skills, which you build for recurring processes, so that Claude knows your vocabulary, your steps, and the outputs you expect. Sharing the plugin in the marketplace makes that work available to your team. Skills should be validated with evals (evaluations) before anyone relies on them, so it makes sense to validate the skills in your plugin first. The Claude Academy course "Introduction to Claude Cowork" covers sharing in its part on sharing and safety.